**Auto mode recommendation in `/insights`**

`/insights`, a Claude Code command, received an auto mode recommendation in version 2.1.281. The recommendation is based on the user's recent sessions, and it estimates how many of the permission prompts in those sessions auto mode could have handled. The number that it gives is an estimate.